**Where a finished file should be saved**

Olivia, a researcher, asks Claude Code to produce charts and a cleaned dataset for a paper. She once found a result she needed sitting in a temporary working folder, and since then she has copied things out by hand at the end of every session.

That folder is Claude's scratchpad, a temporary folder that can be cleared, so anything stored there may not last. Claude Code 2.1.325 (November 13, 2026) changed Claude's instructions to keep files the user will want out of the scratchpad folder.

Olivia updates to 2.1.325 or later to get the revised instructions. The scratchpad itself is still temporary, so if she ever spots a chart or dataset there that she intends to keep, she moves it into her project.